**Q: I only add the `wait` tool to my request once a job is actually running. That's fine, right?**

The recommended pattern is different. In the Claude beta Messages API, the wait tool (`type: "wait_20261101"`, `name: "wait"`), which the model calls when it is idle until a running tool call finishes, should appear in `tools` starting with the conversation's very first request. Declaring it up front keeps the `tools` list identical throughout the conversation instead of changing partway through.

There is also a hard requirement. As soon as `messages` contains a `tool_result` with a `status` of `running`, or any later result for that same tool call, the request must include the wait tool declaration. Including it from the opening turn satisfies both points without extra logic.